The immunology group at Anika's company wants to launch Cell Ranger runs by talking to Claude, but the company lets staff use only approved desktop add-ons. Anika is the Organization Owner of their Claude Enterprise organization, which uses the Desktop Extension Allowlist, the setting that restricts which desktop extensions users can access. On Team and Enterprise plans, she adds the 10x Genomics extension this way:

1. Go to Admin settings > Connectors and click the "Desktop" tab.
2. Confirm that "Allowlist" is toggled on.
3. Click "Browse" and type "10x Genomics" in the search field.
4. Click 10x Genomics, then "Add to your team".

She then tells the group to download the Claude Desktop App and install the extension themselves from Settings > Extensions.